**Changing or removing a `managedProjects` entry**

`managedProjects` lists the ready-made projects that Claude Desktop on third-party platforms (3P), version 20.10192.0 or later, copies to every user. When an administrator edits an entry, the edit doesn't necessarily reach everyone. It updates only those copies in which the user has left the name, the description, and the instructions unchanged. Removing an entry from the list takes nothing away from users: each of them keeps the copy they already have.